**List Memories (Claude API, beta)**

List Memories is the beta Claude API endpoint `GET /v1/memory_stores/{memory_store_id}/memories`. It returns the memories held in a single memory store, where each memory is a text document saved at a path. The store is chosen by the `memory_store_id` path parameter, a string in the format `memstore_...`. Example requests enable the beta with the header `anthropic-beta: agent-memory-2026-07-22`.

```
GET /v1/memory_stores/memstore_01Wf3kQ8tZxB2mVr7HcJ4aNd/memories
```